**Q: Am I right that the privacy-legal policy-monitor sweep report also lists files where it found nothing wrong?**

You are. The sweep report template in the policy-monitor skill, part of the privacy-legal plugin in anthropics/claude-for-legal, has a section called "No action needed". It lists the outputs that were scanned and showed no gaps against the current privacy policy. The stated purpose is to confirm that those outputs were reviewed, so a clean file appears by name instead of going unmentioned. The section comes after the REQUIRED updates and ADVISABLE updates sections and before Next steps. It covers only what was scanned: outputs that the team never saved to the configured folder aren't found by the sweep.